Who is affected when an organization blocks labeled Microsoft 365 content from Claude? The answer is every person whose work or school account belongs to the Microsoft Entra tenant that the Claude Owner or Primary Owner connected. If such a person links that account through the Microsoft 365 connector, the connector refuses the covered files and email bearing the chosen Microsoft Purview labels. That tenant-wide reach is how sensitivity label blocking works on Claude's Enterprise plans, where it is offered with some exceptions.